The custom instructions field for Claude Tag (Claude in Slack) sits on the **General** tab of each scope's page. Those pages are on the **Channels** tab under **Claude's access** at `claude.ai/admin-settings/claude-tag`. The label depends on the scope: **Slack instructions** on the **Slack** page, **Workspace instructions** on a workspace's page and **Channel instructions** on a channel's page. Typing alone saves nothing, so the edit has to be saved from the bar that appears under the field.